**Time zone and format of the attestation end date**

*Is `review_date` a timestamp in the admin's local time? And does the feed ping me on that day?*

No to both. On a Security posture attestation activity in the Compliance API's Activity Feed, `review_date` is an ISO 8601 date that names the UTC day on which the attestation is due to end. Compare it with today's date in UTC, as this Python snippet does:

```python
from datetime import date, datetime, timezone

review_date = activity.get("review_date")
if review_date is not None:
    today = datetime.now(timezone.utc).date()
    due = date.fromisoformat(review_date) <= today
```

Do that check on your own schedule. Not all end dates get an activity when they arrive, so an integration should not wait for one.